**Can engineering start on one model while the rest of the company starts on another? Claude Enterprise.**

Yes, by using a custom role. In Claude Enterprise, the organization default is the model that new conversations start on across the organization, but a custom role can carry its own default model. For members of that role, the role's default overrides the organization default. Set the organization default to the model you want most people to begin with, then give the custom role applied to your engineering group a different default. Engineers on that role start on their role's model instead of the organization's.